An event planner named Greta remembers a vendor comparison that Claude Cowork built for her some time ago. She types "caterers" into search, gets a few chats back, and the comparison isn't among them. She worries that it vanished when her Pro account changed.

The task is still there. In the new Claude experience, which merges Cowork and chat, search covers chats and new conversations but leaves out older Cowork tasks, a current limitation. Greta can find the task by its name in Recents, the single list that holds chats and tasks together. If she has the new look, she can find it in Library. The merged experience is available on Pro, Max, and Ultra plans, and on Team and Enterprise plans where Chat and Cowork unified is turned on.